# Worked example: finding where a service account is a workspace admin

An administrator wants to know in which workspaces a given service account holds the `workspace_admin` role. The Claude API's List Workspaces For Service Account endpoint answers this, because each membership it returns states the account's `workspace_role` for that workspace.

She stores an OAuth access token with the `org:admin` scope in `$ANTHROPIC_API_KEY`. The name follows the documented example, but an Admin API key in that variable would not be accepted. She includes the optional `anthropic-version` header and filters the output with `jq`:

```bash
curl https://api.anthropic.com/v1/organizations/service_accounts/$SERVICE_ACCOUNT_ID/workspaces \
    -H 'anthropic-version: 2026-10-21' \
    -H "Authorization: Bearer $ANTHROPIC_API_KEY" \
  | jq '{next_page, admin: [.data[] | select(.workspace_role == "workspace_admin") | {workspace_id, implicit}]}'
```

The filter keeps two of the six fields shown in the endpoint's example entry. The others are `workspace_role`, which it tests, `created_by_actor_id`, `service_account_id`, and `type`, whose value is `"service_account_workspace_member"`.

She reads the result with three points in mind.

First, a row with `implicit: true` is the default-workspace membership that the API reports when the account has no explicit one. In the raw response it is the first entry of the first page.

Second, this command covers one page only. A non-null `next_page` means that she has to repeat the call with that cursor as the `page` query parameter.

Third, an empty `admin` array has more than one explanation. The account may hold no such role on this page, or it may be archived. The endpoint returns memberships only for an active service account, and an archived one produces an empty `data` array when no `page` cursor is sent.